**Writing `vN/change.md` with or without an analyzer**

`vN/change.md` describes the change made in round N of hill-climbing a Claude-powered app on an eval, and it comes about in one of two ways. It is written directly when the next step is already clear, either because the user named a specific fix or because the last round's result points straight at one. Otherwise a single fresh analyzer subagent, spawned with the Claude Code Task tool, proposes the change. A new subagent each round keeps transcript content from accumulating in the outer session's context.